**Does my shell environment matter when I run Compose for Managed Agents?**

*I keep `ANTHROPIC_API_KEY` exported for client scripts. Surely that's harmless when I restart my self-hosted Claude Managed Agents stack to enable file storage?*

It isn't harmless. Docker Compose passes those variables to your server, which then uses them for model calls. Clear them in the terminal where you run Compose commands:

```bash
unset ANTHROPIC_BASE_URL ANTHROPIC_API_KEY ANTHROPIC_AUTH_TOKEN
```

Two more settings may apply. A stack with extra Compose files needs every file listed in `COMPOSE_FILE`, including `docker-compose.yml` and any `docker-compose.override.yml`. For example:

```bash
export COMPOSE_FILE=docker-compose.yml:docker-compose.egress.yml
```

And if the stack has a custom project name, export that name as `COMPOSE_PROJECT_NAME`.